**Q: My understanding is that the merchant agent in Anthropic's commerce-agents repo only proposes a price and a human makes the call. Have I got that right?**

Yes. The merchant agent's pricing-promotions skill opens with this definition: "A price proposal is a few figures the tools returned, one staged change, and its preview. The operator decides from the preview." A proposal therefore has three parts. The figures come from tool results, there is a single staged change, and the preview of that change is what the operator, the staff member working with the agent, looks at to decide. This matches the repository's general rule that every merchant write is staged until a person approves it.